Priya leads a small engineering team and wonders whether an AI agent can build an application too large to finish in one sitting. She wants a compact working example to read before designing her own setup.

The Autonomous Coding Agent Demo fits that need. It lives in the `autonomous-coding` folder of Anthropic's claude-quickstarts GitHub repository and is a minimal harness, meaning the code that drives the agent, demonstrating long-running autonomous coding with the Claude Agent SDK. It implements a two-agent pattern. An initializer agent handles the first session and prepares the project, and a coding agent handles every session after that. Because the work is spread over multiple sessions, the demo can build complete applications. Priya can begin with `autonomous_agent_demo.py`, the main entry point, and follow the pattern from there.